Four roles are available when a service account is added to a workspace through the Anthropic Terraform provider (public beta). They are "workspace_user", "workspace_restricted_developer", "workspace_developer" and "workspace_admin". The chosen role is set in the `workspace_role` argument, which every `anthropic_workspace_service_account` resource block must include.

```terraform
resource "anthropic_workspace_service_account" "example_workspace_service_account" {
  workspace_id       = anthropic_workspace.example_workspace.id
  service_account_id = "svac_01SDCCSbTxrXDpWc1phhtcfK"
  workspace_role     = "workspace_developer"
}
```